# Mentoring Notes: A New Hire's First Week with Claude Fable 5.1

These are the points that came up while pairing on a tutoring app built on the Claude API.

**Monday.** She searched our code for the setting that enables thinking and found none. Claude Fable 5.1 has a single thinking mode, adaptive thinking, and it is always on. The model chooses how much to think, and the developer steers that depth with the `effort` parameter. She remembered `budget_tokens` from a past job. That manual mode is called extended thinking and belongs to earlier models.

**Tuesday.** Her comparison script omitted `effort` for every model, so the runs were not equivalent. On the Claude API the default is `high` for Claude Fable 5.1 and Claude Fable 5.2, and `medium` for Claude Opus 5.6, Claude Sonnet 5.6 and Claude Haiku 5.5. We set the level explicitly. I added that a Claude model with no listed default effort does not support the parameter.

**Wednesday.** A tutoring session mixes hard proofs with quick vocabulary checks. Per-message effort fits this pattern, because it changes the effort level midway through a conversation and leaves the prompt cache valid.

**Thursday.** She proposed trimming old turns and handing some sessions to another model. Both actions fall under preserved thinking, which defines when thinking blocks from Claude Fable 5.1 stay usable across conversation changes and model switches. She is reading those rules first.

**Friday.** We discussed a current-events module. The reliable knowledge cutoff marks the date through which a model's knowledge is most extensive and reliable. It is June 2026 for Claude Fable 5.1 (whose training data cutoff is the same month), Claude Fable 5.2 and Claude Haiku 5.5, and October 2026 for Claude Opus 5.6 and Claude Sonnet 5.6.